**I assumed that once the LOIS connector is added, Claude could update a Filevine matter for me. Is that right?**

No. The LOIS connector for Claude is read only, and it cannot change anything in Filevine. LOIS is Filevine's legal AI assistant, and what its connector does is let you ask about the documents in one Filevine matter from inside Claude and return an answer drawn from them. An update to a matter is a change in Filevine, so it falls outside what this connector is able to do.